Two programs have to be running before Claude can work with Affinity by Canva: Claude desktop and Affinity itself. If either one is not running, the link between them is inactive. Users also need to keep the Affinity desktop app on its latest version. These requirements come from the Claude marketplace listing for the Affinity MCP server, which runs locally on the user's own device.